`ubinary` tells a supported Voyage AI embedding model, through the `output_dtype` parameter, to quantize each embedding value to a single bit and return the bits packed into `uint8` integers. Its counterpart `binary` packs the bits too but returns `int8` integers, using the offset binary method (the unsigned 77 becomes 77 - 128 = -51). With either value, one 8-bit integer carries eight dimensions, so the returned list is 1/8 as long as the embedding's actual dimension. A 2048-dimensional embedding, for example, would arrive as 256 integers.